**Q: A control failed testing. What goes in the fix write-up?**

The audit-support skill in Anthropic's finance plugin, built for SOX 404 compliance work, sets out five remediation elements for each identified control deficiency:

1. Root cause analysis explains why the control failed, such as a design gap, execution failure, staffing, training or a system issue.
2. The remediation plan names specific actions to fix the control, such as redesign, additional training, system enhancement or added review.
3. The timeline gives a target date for completing the remediation.
4. The owner is the person responsible for implementing it.
5. Validation states how and when the remediated control will be re-tested to confirm effectiveness.